Mei administers the Claude organization of a software agency that opens a separate workspace for each client project. She counts 1,200 of them and plans a script that names nearly all of them, one by one, as senders of traces to a single monitoring target.

The script would call the Claude API's beta endpoint Add a Telemetry Destination Workspace, and it would hit a ceiling: the workspace list of a telemetry destination (the target that receives workspaces' spans, or trace records) holds at most 1,000 workspaces.

The list type gives her another route. An `include` list names the workspaces that the destination covers, whereas a workspace on an `exclude` list is one that the destination leaves out while covering the rest. Mei wants to skip only 30 sandbox workspaces, and 30 entries on an `exclude` list sit far below the 1,000 limit.